A build engineer runs Claude Code unattended in a nightly job with `-p`, the non-interactive flag, in auto mode. He knows that interactive sessions pause for a prompt after the classifier model blocks 3 actions in a row or 20 total, and he worried the job would hang with nobody there to answer.

When a non-interactive `-p` run has no permission host, Claude keeps working past those thresholds. From that point, a blocked action from the main conversation runs only if a `PermissionRequest` hook allows it, so that hook is where he decides which blocked actions may proceed.

If he would rather have the run end when it keeps hitting refusals, the setting to turn on is `permissions.denyInsteadOfPrompting`. With it on, the turn ends after 20 consecutive blocked or refused calls.